Amara's e-learning platform stores course files in several regions. Some files pass through the MCP server itself, and the download storage generates new host names on its own. She's filling in **File hosts** in the Claude connector developer portal and doesn't know what belongs on the list.

For file transfers with a Claude connector, Anthropic approves the hosts involved, so the request gives the full name of each host that Claude sends files to or gets files from. The limit is 50 hosts across all regions. Since files go through her MCP server, Amara includes that server's host as well.

She can't list generated names in advance, so she enters a wildcard for them, such as `*.downloads.example.com`. Anthropic approves a wildcard when the domain is hers and she controls every name under it.